**Curious how default fallbacks pick a model when async tools are in play. Do I get a 400 if some of them aren't compatible?**

With `fallbacks: "default"`, incompatible models are passed over. When a Claude Messages API request has the wait tool, a running result, or a late result of an async tool call, the API skips any fallback model that doesn't support async tools.

Skipping can empty the list. If no fallback model remains for the refusal's category, the refusal stands, so your application still has to handle refusals.

The 400 error belongs to the other form of server-side fallback. When you list models in `fallbacks` yourself, each must support async tools, or the request returns a 400 error.